The MCP Progressive Disclosure Working Group handles growth in scope and growth in membership through different authorities. Any expansion of the group's scope requires Core Maintainer approval, so neither the WG Leads nor group consensus can widen it alone. The approval of someone as a new WG Member of this Model Context Protocol group lies with WG Member sponsors.